"Were we turned down?" a customer asks the team behind an architecture-drawing review tool. The team's Python script prints `None` for that customer, and nobody is sure what to answer.

The script reads `programs.efs`, the Enterprise Frontier Safeguards (EFS) status on the customer's user profile in Claude Platform. An empty value (`null`, or `None` in Python) can't tell the team whether Anthropic declined the profile. When a user profile that was marked as eligible is declined, the status normally reads `rejected`.

To find the cause, the team retrieves the individual profile without any beta whose name starts with `user-profiles-`, since some of those omit `programs`. It then retrieves the profile with the `platform-efs-attestation-2026-11-05` beta and confirms the mark in `policy_attestations`. If the customer is marked and `programs.efs` is still empty, the team asks its Anthropic account team.